The Admin Dashboard is a feature of the Contentful Remote MCP App, which makes Contentful spaces accessible to AI agents. The Claude marketplace listing for Contentful MCP describes it as a simple, purpose-built UI for space administrators. In it, administrators review and update tool permissions, meaning which Contentful tools AI clients may use, without touching code.